The SELECT BRIEF is the instruction text for the commit step of `/math-proof:siege`, the multi-agent skill in the math-proof Claude Code plugin. The judge, the sub-agent directing the attempt, reads the problem, its running notes, the draft `DIR/proof.md` (DIR is the run directory), the final round's results and the claims ledger. Every result offering a concrete route toward the goal, such as a named lemma chain or a specific construction, receives a commit query at the full thinking budget. That query takes the form "Route: [the route]. Write the full rigorous proof."